**We're on Claude Enterprise. If I turn on scanning for Skills, does that check everything our people upload, including through the API?**

It checks only part of it. Skill content scanning is an option that Claude Enterprise organizations can switch on, and it applies to custom Agent Skills (your own packages of instructions and resources for Claude) uploaded in claude.ai and Claude Cowork. Two upload routes fall outside its coverage: the Skills API, meaning the `/v1/skills` endpoints, and the Claude Console. If your developers add Skills by either route, scanning doesn't examine them. For any Skill from an untrusted or unknown source, review all bundled files thoroughly before use, including `SKILL.md`, scripts, and images.